In the Anthropic Python SDK, `client.messages.parse()` sends a structured outputs request, meaning one whose response follows a JSON schema. The schema is given as a Pydantic model class in `output_format`, next to `model`, `max_tokens` and `messages`. Here `client` is an `anthropic.Anthropic()` instance, and a small `Invoice` class names the fields to extract:

```python
import anthropic
from pydantic import BaseModel


class Invoice(BaseModel):
    invoice_number: str
    total_amount: float


client = anthropic.Anthropic()
invoice_text = "Invoice #12345\nTotal: $500.00"

response = client.messages.parse(
    model="claude-opus-5-6",
    max_tokens=4096,
    output_format=Invoice,
    messages=[
        {"role": "user", "content": f"Extract invoice data from: {invoice_text}"}
    ],
)
```